"Understand the change" is the first of four stages in Claude Academy's path for moving an organization to unified Claude, the experience that combines chat and Cowork. It has two parts. The Enterprise Owner or admin first sees what changes for the organization's members, and then forwards that information to three groups: IT, security and procurement. The next stage is "Review security."